Sofia, a graduate student tuning a skill that formats her lab's analysis scripts, quits and relaunches Claude Code after every small wording change. She loses her conversation each time.

The restarts aren't needed, because Claude Code watches skill directories for file changes. When she adds, edits, or removes a skill, the current session picks up the change. The watched locations are `~/.claude/skills/`, the project's `.claude/skills/`, and any `.claude/skills/` inside a directory added with `--add-dir`.

Sofia can save `SKILL.md` in her editor and continue in the same session. If she creates a new skill and it doesn't appear, she can run:

```
/reload-skills
```

There is one exception: in bare mode, Claude Code doesn't watch skill directories. Live detection also covers `SKILL.md` text, so other parts of a folder that doubles as a plugin need `/reload-plugins`.